**Verification of our Cloud Storage bucket didn't pass. I assume I have to register it from scratch every time that happens?**

Only when a failure message says so. In Enterprise Frontier Safeguards customer-owned storage (beta), a failed check makes the Admin API's activate request return a 400 error with `storage_verification_failed` in `error.details.error_code`. Each entry in `error.details.failed_checks` carries a `message`; carry out what every one of them asks, then send the activate request again for the same External Storage (Anthropic's record of your bucket). If the fix involved applying the Terraform file again, let 10 minutes pass first. The exception is a `message` that tells you to create new External Storage, in which case you activate the new record in place of the old one.